During testing of a garden-irrigation controller, Claude keeps calling the weather tool with missing or malformed arguments. The tool's description is a single short line.

On the Claude API, an invalid tool call usually means that Claude didn't have enough information to use the tool. The development-time fix is a more detailed `description` in the tool definition: what the tool does, when it should and shouldn't be used, what each parameter means, and any caveats.

Strict tool use adds schema conformance. With `"strict": true` in the tool definition, each completed call matches the tool's `input_schema`, the JSON Schema object that defines its parameters. The setting is one field, placed alongside `name`, `description` and `input_schema`:

```json
"strict": true
```

The irrigation developer can apply both changes to the same definition.